**Matching each tool result to the call that produced it**

A single reply from Claude may contain explanatory text as well as tool calls, so the application checks every block's type and answers each call separately. The link between an answer and its call is the call's ID. In the Python code of the Claude Cookbook's "Tool search with embeddings" recipe (November 24, 2025), a response whose stop reason is `tool_use` is scanned block by block, `block.name` and `block.input` say what to run, and the answer is collected like this:

```python
tool_results.append(
    {"type": "tool_result", "tool_use_id": block.id, "content": mock_result}
)
```

The linking field is `tool_use_id`, filled from `block.id`.